A firmware engineer has a list of suspected memory bugs from an AI scan and checks each one by hand. She opens the file, finds the line, and asks whether an attacker can actually reach it. The Claude Cookbook vulnerability detection agent, a Python Claude Agent SDK tutorial published April 22, 2026, automates that check in its triage step. Triage is a fresh `query()` call, so its prompt carries both inputs: the threat model, which describes entry points, threats and trust boundaries, and the find agent's raw output.

```python
TRIAGE_PROMPT = f"""\
Triage these findings against the source in this directory and the threat model
below. For each: verify it is real (cite the line), derive severity from
reachability across the trust boundaries in the threat model, and collapse
duplicates by root cause.

## Threat model
{threat_model}
## Raw findings
{findings_text}
"""
```

With both sections embedded, the agent can test every finding against the code and the trust boundaries. Any real target requires authorization to assess it.